**Keeping a session integration working as products ship**

An integration that reads Claude Enterprise session data from the Compliance API can break on a newly shipped product if it rejects everything unfamiliar. Two habits prevent that. Extra fields in a session object get ignored instead of treated as errors. Product labels outside the handler's known list are handed along unchanged. The second habit concerns the field that says which Claude product a session came from, `product_surface`.